**Level 3 RAG pipeline: end-to-end accuracy**

Level 3 is the most advanced pipeline in the Claude Cookbook guide "Retrieval augmented generation" (published July 2, 2024). It adds summary indexing and re-ranking with Claude to a basic Retrieval Augmented Generation (RAG) system, in which Claude answers from a knowledge base. On the 100-question evaluation it reached an end-to-end accuracy of 0.81, or 81%. That figure came from a recorded run with Claude 3 Haiku generating the answers and Claude 3.5 Sonnet judging them, so a re-run on current models will produce different absolute values.